A backend lead is drafting house rules for his team's Model Context Protocol (MCP) servers. One draft rule says every list must be returned inside a container, like this:

```json
{ "items": [...] }
```

The protocol's own proposal went the other way. SEP-2106, created on 2026-01-06 and now Final, considered requiring arrays to be wrapped in objects and rejected it. Wrappers add unnecessary complexity to responses and conflict with common API design patterns. They also prevent direct schema validation of the actual response structure, and JSON Schema already handles array validation.

His team can instead declare `"type": "array"` in a tool's `outputSchema` and return the bare list in `structuredContent`, the result's structured data field. A different rule belongs in the draft: pre-SEP clients may reject non-object values, so servers returning arrays or primitives MUST also emit a `TextContent` block containing the serialized JSON.